Progress on the issues that led them to seek care is reported by 95% of patients, according to the Claude marketplace listing for Rula, a connector that helps users find a mental health provider who takes their insurance. A caveat accompanies the number: "Results may vary based on the patient, provider, and individual patient conditions." Both the statistic and the caveat come from Rula's own listing.